A Compliance Access Key can read a Claude Enterprise organization's plugins on its own, provided that the Compliance API is turned on. All Plugins API `GET` endpoints are open to it under that condition, though validating a marketplace and making writes are outside the grant. The access comes from the scope that the Compliance API uses for effective settings and for organization metadata, meaning names, types, roles, and groups: `read:compliance_org_data`.